**A plugin brings its own MCP server. How do I control its tools in Claude Desktop on 3P without adding a second connection?**

Add a `managedMcpServers` entry with `transport` set to `policy-only`, which the in-app configuration window labels **Tool permissions only (plugin server)**. The entry connects to nothing; it only sets the plugin server's tool policy.

Its `name` has to match the server's name exactly as the plugin declares it, and a name that matches no plugin server does nothing. For that server, the entry takes priority over `orgPluginSettings`. Remember to include `toolPolicy`, because a `policy-only` entry without one leaves the server unrestricted.